**Q: What does `agent_toolset_20260401` give an agent, and what permission policy does it start with?**

`agent_toolset_20260401` is the pre-built toolset in Claude Managed Agents (beta). An agent that has it can write code, read files, search the web, and more. Its default permission policy is `always_allow`, visible under `default_config` in the response when the agent is created:

```json
{
  "type": "agent_toolset_20260401",
  "default_config": {
    "permission_policy": { "type": "always_allow" }
  }
}
```

That policy applies unless you configure one yourself. If `always_allow` isn't what you want for the agent, set a permission policy explicitly.